**I thought any image under 8000 pixels was fine in Claude Code. Why did a smaller one fail late in a long session?**

The 8000-pixel figure isn't the only limit. For images sent from Claude Code, the API accepts up to 8000 pixels on the longest edge for a single image, but the limit falls to 3000 pixels once more than 20 images are in context. An image that would pass alone can therefore be over the limit in a conversation with many images.

Resize images before pasting them. If Claude Code shows the `dimension limit for many-image requests` message, run `/compact` when the message names it, or start a new session with fewer images.